Output from a slow tool does not have to wait until the tool is done. An application on the Claude Messages API that has already answered a call as running can add another `tool_result` block to a later `user` message, reuse the earlier call's `tool_use_id`, and mark the block as running again. Async tools call this a progress update.

```json
{
  "type": "tool_result",
  "tool_use_id": "toolu_22",
  "content": "Job 9: export continues. 40 of 100 files written so far.",
  "status": "running"
}
```